An application that logs consumption after an agent finishes its work should let the Claude Managed Agents (beta) session go idle, then fetch the session object. At that point the object carries the newest cumulative totals for tokens, server-executed tools, active time, and list cost. An abbreviated response looks like this:

```json
{
  "id": "sesn_01...",
  "status": "idle",
  "usage": {
    "input_tokens": 5000,
    "output_tokens": 3200,
    "active_seconds": 342.5
  }
}
```

The totals live under `usage`, which C# and Go name `Usage`.